Permanently deleting transcript versions from a customer-held Amazon S3 bucket takes a particular kind of session on the transcripts role in Enterprise Frontier Safeguards (EFS) on Claude Platform. Such a session can enumerate versions under `transcripts/*` with `s3:ListBucketVersions` and erase them with `s3:DeleteObjectVersion`. Just one Anthropic role, `anthropic-storage-broker-transcripts`, is able to open it, because the deny statement `OnlyNamedRolesMayRemove` in the CloudFormation trust policy blocks all others. The session is marked by its source identity, the label that names its job, which here is `anthropic-efs-transcripts-removal`.